When a safety classifier declines one of the items that an extraction job sends to Claude Haiku 5.5, nothing on the server steps in as a fallback, because this model has no server-side fallback. The application learns of the decline from the response's stop reason, the field that records why the response ended. The value to test for in Claude Haiku 5.5 responses is `stop_reason: "refusal"`.